Lab technician Oksana pasted https://www.anthropic.com/legal/privacy into a new claude.ai chat and asked two questions about it, but Claude couldn't open the link. She was about to give up and let Claude answer without reading the text. Two fixes are available when Claude can't open a link in a claude.ai chat. She can turn on web search, or she can attach the document to the chat instead. After either step she repeats her request, asking Claude to answer from that document only and to cite the specific language. If her lab uses a Team or Enterprise plan, the document to supply is a different one: Anthropic's Commercial Terms and Data Processing Addendum or her institution's own agreement, as her administrator advises.